Is there a way to hook Zoho Payroll up to Claude?

Yes. Claude's marketplace carries a Zoho Payroll connector at claude.com/marketplace/plugins/zohopayroll, and its page has an "Add to Claude" button. The listing describes the product as the Zoho Payroll MCP Server and says that it "lets AI assistants manage payroll operations and employee compensation using natural language." It also names payroll processing among the things an assistant can handle through the connector. In other words, according to the listing, someone asks the AI assistant for payroll or compensation work in ordinary language, and the assistant manages that work through the Zoho Payroll connector.